To make one tool available or unavailable to Claude regardless of the toolset's default, a Terraform configuration for a Managed Agents agent on Amazon Bedrock sets a flag on that tool's own entry. The flag takes precedence over `default_config`, which otherwise applies to every tool in `agent_toolset_20260401`. In the `anthropic_beta_bedrock_agent` resource of the Anthropic Terraform provider, this flag is the Boolean `enabled`, found on `grep`, `read` and `web_fetch` within `tools.agent_toolset_20260401.configs`.

```terraform
tools = [{
  agent_toolset_20260401 = {
    configs = [
      { grep = { enabled = true } },
      { read = { enabled = false } }
    ]
  }
}]
```